Lena is a wedding photographer whose portfolio site holds galleries and short highlight films. She is happy for her written pages to be found, but she would prefer that the pictures and clips stay out of Claude's web search. So far she has only added a polite notice in the site footer asking that the media not be reused.

The method that fits is disallowing crawling with robots.txt, a file of rules telling crawling bots what they may access on a site. Anthropic's search partners only index images and videos that their bots are allowed to crawl. Lena should therefore write robots.txt rules that block her media files, which prevents those bots from accessing them. This option applies to images and video. Other options, such as removing content, password-protecting files or disallowing Anthropic's bots, apply to all content types.